A CTO has approved several agents that edit their own instructions from team feedback. Each individual change looks sensible, but she cannot tell whether the overall system is actually getting better.

The Warp team, which runs self-improving agents built on the Claude Platform, recommends watching the global metrics that humans already eyeball: time to merge, contributor count, and cost. Those numbers should also be fed back into the improver agents, the scheduled observers that read feedback and propose edits to each agent's base skill file. For rollout, Warp advises a crawl-walk-run approach to deployment. For the CTO, this means tracking those three measures across the repository, passing them to the improvers as input, and widening the agents' use in stages.